An engineer on a Rust ticket-routing backend wrote a helper that loops over Claude's reply, pulls out the text and parses the JSON by hand. Each customer supplies a different field layout, so there is no fixed struct to parse into.

The requests already use structured outputs, the Claude API feature that makes a response follow a JSON schema sent with the request. The Claude Rust SDK has a method for reading such a response: `response.parse_output()?`. When the schema was sent as raw JSON, the result can be read into a `serde_json::Value`, with the type annotation naming the target:

```rust
use serde_json::Value;

let response = client.messages().create(params).await?;
let contact: Value = response.parse_output()?;
println!("{contact:#}");
```

In this code, `params` is the request carrying the schema. With a contact-extraction schema, the printed value is a JSON object holding `name`, `email`, `plan_interest` and `demo_requested`. The hand-written helper is no longer needed.